Server or client: those are the two places where a Java application can arrange a fallback for a refused Claude request. Where server-side support exists, the beta messages call accepts the `fallbacks` parameter (beta header `server-side-fallback-2026-07-01`). For a provider without that support, the Claude Java SDK offers `BetaRefusalFallbackInterceptor`, which works on the client side. A worked example of the interceptor sits in the SDK repo at `anthropic-java-example/src/main/java/com/anthropic/example/FallbacksExample.java`.